Students using a math tutoring app watch Claude's explanation appear word by word, and what bothers them is the blank screen before anything shows. The metric for that wait is time to first output (TTFT), also called time to first visible output. It measures how long until the first text or tool call appears, after any thinking, so time spent thinking is part of the wait.

In the `/claude-api latency-optimize` workflow for Claude API applications, the developer answers "Which latency metric matters most?" with "Time to first output, TTFT". It is the best choice when someone watches the response stream, as these students do. If the app instead held the whole answer and showed it at the end, the workflow would use the developer's choice but say plainly that first-output timing means little until the app streams.